Flume, the Claude marketplace plugin for finding and pricing tile and vinyl flooring for US projects, includes two components. The first shares the plugin's name, Flume, and connects to `mcp.tryflume.ai`. The second is called `flume-search`. Both appear under the "What's included" heading on the plugin's page at claude.com.